Pushing a weekend cancellation deadline to the following business day would have the notice arrive after the window has closed. For that reason the adjustment only ever goes earlier: Friday for a date on either Saturday or Sunday, and the prior business day for a holiday under the contract's governing law. Anthropic's renewal-tracker skill, part of the claude-for-legal commercial-legal plugin, gives Claude this roll-back rule for computing or ingesting a cancel-by date.